**Model entries and ID mapping: two remedies for one error**

On a self-hosted Claude Managed Agents server that uses the Claude API (`inference.provider` value `anthropic`) or Amazon Bedrock (`bedrock`), one message, `model is not supported`, appears when an agent is saved with a newer model that the server hasn't found. "Newer" here means newer than the server's release. The message has two causes worth checking, and each has its own remedy.

The first cause is that the server cannot read the provider's model list. How that happens depends on the provider. Under `anthropic`, a gateway set in `ANTHROPIC_BASE_URL` might not serve the list. Under `bedrock`, the operator should inspect the list permissions along with `inference.list_models`. To work without the list, the operator adds a *model entry* for the model to the server's settings. The entry allows the server to use the model even though the list remains out of reach.

A new entry should carry a value for `effort_default`. If the operator leaves it out, the model can end up with the default effort level of an earlier model.

The second cause is specific to Amazon Bedrock, which may list the model under another ID. The remedy in that case is to map the model ID.

| Diagnosis | Providers | Remedy |
| --- | --- | --- |
| Model list can't be read | `anthropic`, `bedrock` | Add a model entry and set `effort_default` to use the model without the list |
| Model is listed under another ID | `bedrock` | Map the model ID |

Restart the servers after changing a setting.